**Q: I usually treat description fields as notes for my teammates. Is the one on an Anthropic Bedrock memory store only for humans reading the Terraform?**

It isn't. On `anthropic_beta_bedrock_memory_store`, in the Anthropic Terraform provider, the `description` is shown to the agent in sessions that attach the store. Word it so that it is useful to the agent, by saying what the store contains.

The argument is optional free text of up to 1,024 characters. For a store named "User Preferences", for example:

```terraform
resource "anthropic_beta_bedrock_memory_store" "example_beta_bedrock_memory_store" {
  name        = "User Preferences"
  description = "Per-user preferences and project context."
}
```

The store's `name` reaches the agent in the same way.